A small travel agency's developer, Amara, generates itinerary suggestions with Claude. Her template inserts only three short values from a web form: destination, budget and trip length. They are scattered among her instructions, and she assumes that so little text isn't worth organizing.

XML tags can still improve clarity when the interpolated content, the text inserted through template variables, isn't massive. One use is grouping several related values into a single tagged block, so that Claude sees them as one set of input. Amara collects her three values under a descriptive tag name of her own:

```
<traveler_information>
- Destination: {prompt_inputs["destination"]}
- Budget: {prompt_inputs["budget"]}
- Trip length: {prompt_inputs["trip_length"]}
</traveler_information>
```

She keeps her expectations modest, since simple prompts might not show dramatic improvements from tags.